**`ValidAudience` and related `AddJwtBearer` settings in a C# MCP server**

`ValidAudience` names the audience, meaning the intended recipient, that a token must carry. In this Model Context Protocol (MCP) server configuration for the C# SDK on .NET 10, it is the URL clients connect to, with `IgnoreTrailingSlashWhenValidatingAudience` turned off. The same block allows only `SecurityAlgorithms.RsaSha256`, uses `sub` as the name claim, disables `MapInboundClaims`, and sets `BackchannelTimeout` to 5 seconds.

```csharp
var mcpServerUrl = "http://localhost:3000/mcp";

// inside AddJwtBearer(options => { ... })
options.BackchannelTimeout = TimeSpan.FromSeconds(5);
options.MapInboundClaims = false;
options.TokenValidationParameters = new TokenValidationParameters
{
    ValidAudience = mcpServerUrl,
    IgnoreTrailingSlashWhenValidatingAudience = false,
    NameClaimType = "sub",
    ValidAlgorithms = [SecurityAlgorithms.RsaSha256],
};
```